**Q: What does a portfolio sweep in the code-modernization plugin measure for each system?**

Portfolio mode of `modernize-assess`, in Anthropic's plugin for Claude Code, gathers these metrics per system:

- SLOC (source lines of code) and dominant language, from `cloc --csv`, else `scc`, else `find` + `wc -l`.
- File count.
- Complexity, measured one way for every system: `scc`'s per-file complexity summed and divided by KSLOC (thousands of SLOC), plus the most complex single file. Without `scc`, decision keywords are counted the same way everywhere.
- Dependency freshness, meaning the manifest's age or pinned-version count.
- Documentation coverage: source files whose opening comment describes the file rather than just a license, and whether architecture docs are present.
- The COCOMO index, a relative size measure.